# Matching Claude spans to what your platform accepts

What your observability platform tolerates decides how big Full content spans from Claude API OpenTelemetry tracing should be. If the platform, or a proxy placed ahead of it, turns away large requests, a smaller cap is the fix. If the platform takes bigger payloads, a higher cap or none at all preserves long prompts and responses, and an entire 1M-token context window takes roughly 4 MB. The value to adjust in both situations is the span content limit.